An open changes pane in Claude Code survives `/clear`, which rereads the repository on display, but `/resume` closes it. Both commands drop the session's state and the pinned repository with it. Running `/diff` toggles the pane, reports whether it opened or closed, and records that choice; with the pane closed and no repository pinned, it pins one. A `/diff` begun while the previous run is unfinished has no effect. The diff mod implements these behaviours in its `command.run` hooks for `diff`, `clear` and `resume`.